**Q: We keep adding tools to our Claude agent, and the definitions alone are now enormous. Does every one have to be in the prompt on every call?**

They don't. Tool search on the Claude API lets you mark tools `defer_loading`, and those tools stay out of the prompt until the model's search loads the ones it needs. It is a form of progressive disclosure, which means keeping context out of the prompt until the model needs it.

Check the size of your definitions first: tool search tends to pay off once they run past about 10,000 tokens. Like other ways of sending fewer input tokens, deferring can add an extra call or more tokens downstream, so test the agent with and without it on your eval.